A developer integrating Zoom meetings into an iOS app has to deal with SDK initialization and authentication, a choice between default and custom user interfaces, the flows for joining or starting a meeting, and in-meeting features. These are the topics named in the scope of the Meeting SDK iOS Guide, which belongs to the partner-built Zoom plugin for Claude in the anthropics/knowledge-work-plugins repository on GitHub.